**Being told that a new routine has no connectors**

A bare confirmation left out a useful detail when a freshly made routine lacked connectors. As of September 10, 2026, Claude pointed out the absence and described how connectors could be added. The Claude Code 2.1.268 release notes reported this for one specific path: creating a routine from a conversation in Claude Code on the web.